**Remembering when you last wrote to someone**

Elena raises funds for a community theater and keeps sticky notes about whom she has emailed and whom to nudge. A volunteer developer wants the inbox itself to maintain that history.

A close model is the Contact Relationship Tracker example for the TypeScript email agent demo in `anthropics/claude-agent-sdk-demos`. It is part of the UI State and Components Specification, so it is a design, not confirmed shipped behavior. The persistent UI state has the ID `contact_tracker` and starts as `{ contacts: {} }`. A listener script, `contact-tracker-listener.ts`, updates that state on every email sent or received.

React components show an interaction history timeline (`contact-timeline.tsx`), a frequency heatmap (`contact-heatmap.tsx`) and a graph of relationships (`contact-network.tsx`). Elena's sticky notes map to actions: `add-contact-note.ts` adds a note to a contact, `set-followup-reminder.ts` sets a reminder, and `update-contact-importance.ts` changes a contact's importance level.